**`mcp-tunnel-cert`: manual certificate renewal**

The `mcp-tunnel-cert` Secret holds the server certificate of a Claude Platform MCP tunnel (research preview) installed by Helm without programmatic access. This mode has no cert-renew CronJob. From the `mcp-tunnel/` directory kept after install, sign a new certificate with the existing CA, without regenerating the CA, and update the Secret. The proxy hot-reloads it from the mount.

```bash
export TUNNEL_DOMAIN=YOUR_TUNNEL_DOMAIN_HERE
openssl req -new -key data/tls.key -out /tmp/server.csr \
  -subj "/CN=${TUNNEL_DOMAIN}"
openssl x509 -req -in /tmp/server.csr \
  -CA data/ca.crt -CAkey data/ca.key -CAcreateserial \
  -out data/tls.crt -days 90 -extfile data/tls.ext

kubectl -n mcp-tunnel create secret generic mcp-tunnel-cert \
  --from-file=tls.crt=data/tls.crt --from-file=tls.key=data/tls.key \
  --dry-run=client -o yaml | kubectl apply -f -
```